`stop_reason: "max_tokens"` in a Messages API response means that output hit the request's `max_tokens` limit. On Claude Sonnet 5.6 this can happen before any text is written, because thinking is billed as output and counts toward that same limit. Code should therefore check the stop reason. In the Python SDK, given a `response` from `client.messages.create`, this line displays it:

```python
print(f"Stop reason: {response.stop_reason}")
```